A weather-alert service's developer wrote one hash function for both the bottom and the upper levels of a hash tree, plain SHA-256 with no prefix. Proofs for records of Anthropic's access never reach the signed root.

The Access Transparency transparency log (beta, Compliance API) is a Merkle tree hashed the RFC 6962 way, with a different prefix byte for each kind of node. A leaf, which represents one event, hashes as `SHA-256(0x00 || entry)`. The entry is the leaf's version byte followed by the UTF-8 bytes of its canonical JSON. An interior node hashes as `SHA-256(0x01 || left || right)`. In Python:

```python
import hashlib

def leaf_hash(version: int, canonical_json: str) -> bytes:
    entry = bytes([version]) + canonical_json.encode("utf-8")
    return hashlib.sha256(b"\x00" + entry).digest()

def node_hash(left: bytes, right: bytes) -> bytes:
    return hashlib.sha256(b"\x01" + left + right).digest()
```

The `0x00` prefix and the version byte are separate bytes, and a leaf needs both.